A junior site reliability engineer is about to roll back a release because the channel's bot blamed it for an outage. He isn't sure how much to trust the write-up.

`ONBOARD.md` in Anthropic's oncall-kit recommends that he click one evidence link before acting. Each claim in a diagnosis from the kit's Claude on-call agent carries a link to the query, panel or diff behind it. A claim with no link is labeled a hypothesis, and he should treat it as one.

The guide also says the confidence level is honest: "Medium" means medium. If he remains suspicious, the diagnosis ends with a "would change my mind" line that tells him exactly what to check. So he opens the linked diff, reads the stated confidence, and checks that last line before making the rollback decision himself.